**Status review: settled, evolving and open design points in n8n's AI Workflow Builder**

n8n's AI Workflow Builder uses Claude to create automation workflows through chat. This review sorts its design points by how far along they were at the time of the Claude customer case study on n8n.

**Settled: the conversation lives in the product.** Many users once kept n8n in one tab and a chat-based LLM in another, pasting suggested workflows across, hitting errors and repeating. The external model lacked context about what was going on inside n8n. The builder has that context, and the case study says errors became more diagnosable and suggestions more relevant as a result.

**Evolving: architecture and prompts.** Since launch, workflow creation has been divided among specialized agents in a multi-agent system, and the team's prompts are heavily tailored to Claude Sonnet 4.5. Prompt work on specific node types was ongoing. JP van Oosten, Engineering Manager of n8n's AI team, credited that work for an internal result: when the builder assembled a complex workflow for tracking engineering progress, it got multiple form nodes right on the first attempt.

**Experimental: code generation.** n8n had run early tests in which Claude writes code and does not make tool calls. The results were promising with more capable models.

**Open: when the user sees the workflow.** In the version described, a completed workflow appeared only at the end. Experienced users construct automations incrementally, and the team was exploring whether a builder that worked node-by-node or subgraph-by-subgraph might tighten the feedback loop. Such an approach could let users shape a workflow while it takes form.